To create a certificate for a given tunnel, the Claude API's beta organization reference lists a POST request to the path below, in which `{tunnel_id}` stands for the tunnel's identifier.

```
POST /v1/organizations/tunnels/{tunnel_id}/certificates
```

This call is marked deprecated. It belongs to the MCP tunnels part of the reference, where its name is Create Tunnel Certificate.